Every night, a retailer's reset job clears custom access rules from a list of Claude plugins. It worked on the first run. On the second it logged `404` errors, although every plugin still existed.

The job calls `DELETE /v1/organizations/plugins/{plugin_id}/installation_settings/{target}` in the Claude Enterprise Plugins API, which removes one target's installation setting from an organization-owned plugin. When the target holds no setting of its own, the call returns `404`. That covers a group with no setting, and it also covers the `organization` target of a plugin that already inherits its marketplace's default. The first run removed the settings, so the second had nothing to remove.

To send only useful deletes, the job can first call `GET /v1/organizations/plugins/{plugin_id}/installation_settings`, which lists the settings the plugin holds.